**curl example for Deny Spend Limit Increase Request**

The Claude API's Deny Spend Limit Increase Request endpoint can be called from a shell with curl. The command places the request ID in the URL, passes the API key as a bearer token in the `Authorization` header, and sends an empty JSON object as the body.

```bash
curl https://api.anthropic.com/v1/organizations/spend_limit_increase_requests/$SPEND_LIMIT_INCREASE_REQUEST_ID/deny \
    -H 'Content-Type: application/json' \
    -H 'anthropic-version: 2026-10-21' \
    -H "Authorization: Bearer $ANTHROPIC_API_KEY" \
    -d '{}'
```

The `anthropic-version` header, shown here with the value `2026-10-21`, is optional for this endpoint.